**Still learning how claude.ai projects work. Do a project's chats and cloud sessions share its fate when it's deleted with the Compliance API?**

Not all of them. On a project in the new projects experience (Claude Enterprise), the Delete project endpoint deletes the project together with its remote sessions, but some of those remote sessions can remain, and so can some chats. For example, a chat from an upgraded classic project stays when its session is deleted. Get chat messages still returns its messages, although the chat can stop taking new ones and lose content that only its session held. To remove such a chat, call Delete chat with a Compliance Access Key that has the `delete:compliance_user_data` scope:

```
DELETE /v1/compliance/apps/chats/{claude_chat_id}
```